**My request for a Claude Tag Bundle credential failed. Where in the response do I find the actual reason? The status code alone isn't telling me much.**

Read `error.details.error_code` in the response body. The Get Bundle Credential endpoint, `GET /v1/organizations/claude_tag/bundles/{bundle_id}/credentials/{credential_id}` in the Claude API's beta Claude Tag organization API, puts its specific error codes in that nested field. An example is `api_key_scope_missing`.

The status can't distinguish those codes, because all four that are listed for this endpoint come with HTTP 403. The endpoint can also return the Claude API's general HTTP errors, as any method can, so your error handling should cover failures beyond those four codes as well.